**After switching from the legacy Usage and Cost API, my parser can't find `results`, and I only get 20 items per page. What changed?**

The response shape did. In the legacy API, `data` holds time buckets, oldest first and including empty ones, and each bucket has a `results` list mixing dimensions with metrics. `limit` there counts buckets.

The beta Usage and Cost Analytics API makes `data` a list of rows ranked by `order_by`. Each row has its own `starting_at` and `ending_at`, keeps dimensions under `group`, and keeps metrics under `usage` or `cost`. A combination without usage or cost gets no row at all.

`limit` now counts rows per page. It accepts 1 to 1,000 and defaults to 20, which explains your page size. How many pages you get depends on how many combinations have data.